**Asking Claude for a flag in plain words**

A request such as "list all active flags" is an ordinary sentence, and it is one way to work with feature flags on Spotify Confidence from Claude Code. A user might likewise tell Claude to "create a feature flag for the new checkout flow" or to "resolve flag values for user segment X". All three are example prompts for the Confidence plugin, which lets users phrase their flag work in natural language.